**Reading the server's answer: four responses around Managed Agents workflow runs**

Status codes are easy to misread when a Claude Managed Agents session (beta) has a dynamic workflow run, the multi-thread job an agent starts for work with many pieces. A run is open until it ends, and a paused run is still open.

**200 on a tool confirmation.** This does not prove that the tool ran. Once a run finishes with a thread, or the run ends, a call from that thread still waiting on your client is void. The server writes no result for it, a late confirmation returns 200 anyway, and a late tool result can be refused with a 400. An interrupt is different: the call might still be waiting afterward and should be answered.

**400 on `sessions.update()` of the `agent`.** The code `workflow_run_open` appears while any run is open, paused or not. Interrupting and retrying fails, because an interrupt ends no run. Ask the agent to stop its runs, or wait for every `workflow_run.status_ended`, remembering that a paused run might not end by itself.

**Success or 400 on archive and delete.** Here refusal is only one possibility. The server might answer 400 (its `error.details.error_code` can be `"workflow_run_open"`) or might accept and end the run, regardless of the session's reported status. Send neither while the run's work matters to you.

**A new idle after a budget change.** Suppose the session reports `budget_reached` but nothing that paused at the budget still waits: no run, no thread and no unread ending notice. The update then starts nothing, and the session emits a fresh `session.status_idle` without `budget_reached`. A notice that your interrupt holds does not count as waiting.